An error-flagged `tool_result` block reports a failed client tool call to the Claude API. A client tool is one that your code executes. The block travels in a `user` message and uses three fields besides `type`. `tool_use_id` repeats the `id` of the `tool_use` block that is being answered, `content` holds the error message, and `is_error` is `true`.

```json
{
  "role": "user",
  "content": [
    {
      "type": "tool_result",
      "tool_use_id": "toolu_01A09q90qw90lq917835lq9",
      "content": "ConnectionError: the weather service API is not available (HTTP 500)",
      "is_error": true
    }
  ]
}
```